# Review: permission rules for a sandboxed Claude Code project

A teammate proposed these rules for a project that uses Claude Code's Bash sandboxing, the feature that limits where Claude's shell commands write and which hosts they reach.

```text
Allow:  WebFetch(domain:example.*)
Allow:  WebFetch(domain:example.com)
Allow:  Bash(curl *)
```

**Line 1: rewrite the wildcard.** The sandbox can ignore a wildcard that comes later in the name, as in `example.*`. A domain in a rule should be an exact host such as `example.com` or a subdomain wildcard such as `*.example.com`.

**Line 2: correct, with a wider reach than the name suggests.** Claude Code can apply `WebFetch(domain:host)` allow and deny rules from settings files to sandboxed commands. It can do the same with `Edit(path)` allow and deny rules for write paths and `Read(path)` deny rules for read paths. More domain rules may appear over time, because choosing **Yes, and don't ask again** on a network prompt adds a `WebFetch(domain:host)` allow rule.

**Line 3: reconsider.** Unsandboxed retries and excluded commands that match an allow rule such as `Bash(curl *)` can skip approval. A `curl` command that Claude retries outside the sandbox could therefore run with no prompt. Read-only excluded commands can skip approval too, and so can excluded filesystem commands such as `mkdir` and `touch` in `acceptEdits` mode.

**General comment.** By default, the operating system blocks direct connections from sandboxed commands, and a sandbox network proxy on the computer checks each host against the allowed and denied domains. The proxy checks hostnames, which can leave room for domain fronting even after line 1 is fixed.